Labeling an option in an assignee dropdown

A project-tracking tool lets users assign a ticket to a teammate or to an automated worker. The worker runs on Claude Managed Agents (in beta), and the front-end developer needs text for its entry in the "Assign to" dropdown. The placeholder currently reads "Claude", sitting between two human names.

Anthropic's branding guidelines for partners integrating Claude Managed Agents answer this directly: "Claude Agent" is an allowed name, and it is the preferred form for dropdown menus. The developer should change the entry to "Claude Agent".

The placeholder does not fit here, because the bare name "Claude" is allowed within a menu already labeled "Agents", and this menu is labeled "Assign to". Even though the worker handles engineering tickets, "Claude Code Agent" is not an option, since the guidelines disallow that name.